**Low effort missed my quality bar, but medium on the same Claude model cleared it by one point. Can I lock that in as my best option?**

Run it a second time first. This matches a replay of a measured migration on a frontier-hard eval: the entry configuration at low effort failed the quality floor, and the same tier at medium effort passed by one point. That margin sat inside the noise bar, the score variation you see across repeats of one configuration. A pass that close gets a second run before promotion to incumbent, the configuration whose cost is used to prune other candidates. A lucky pass is expensive because it sets that cost and can prune the true winner.